Getting leads into Slack, HubSpot, Clay, Apollo, Salesforce, Attio or a CRM is a use claimed by a plugin in the Claude marketplace that shares HTML made in Claude as a link. Its listing describes capturing the leads and then exporting them by webhook to those destinations. The plugin in question is Send.